**Layout strategies in the Zoom plugin's video-sdk/windows skill**

The `video-sdk/windows` skill, part of the partner-built Zoom plugin in anthropics/knowledge-work-plugins, names four ways to arrange multi-user video in an app built on the Zoom Video SDK for Windows. They are a grid layout (2x2 or 3x3), a scrollable gallery view, a large view of the active speaker with thumbnails, and picture-in-picture. The list accompanies the skill's rule that each participant needs their own window handle (HWND).